**Q: I'm writing a small admin script with the Anthropic Python SDK and want to look at our organization's connector requests. I assumed I'd fetch one by some `request_id`. Is that how it works?**

Not quite: the identifier is called `directory_connector_id`. Connector requests are read through the beta resource `client.beta.organization.connector_requests`. To fetch one, call `retrieve(directory_connector_id, **params)`, which sends GET /v1/organizations/connector_requests/{directory_connector_id} and returns a `BetaConnectorRequest`. To get the collection, call `list(**params)`, which sends GET /v1/organizations/connector_requests and returns a `SyncPageCursor[BetaConnectorRequest]`.

```python
# client is your Anthropic Python SDK client
requests_page = client.beta.organization.connector_requests.list()

request = client.beta.organization.connector_requests.retrieve(
    directory_connector_id
)
```

Both are GET calls, and both accept additional params as keyword arguments.